**Can I auto-forward every URL from my tool results?**

*Experienced backend dev here. On Claude Managed Agents (beta) with async tools, my ticket-lookup tool returns links that the agent needs to open with web fetch. My plan is a loop that copies every link into the conversation. Any objections?*

One: your loop is missing a check. Sending the URL in a `user.message` event is the right route, because a URL in a custom tool's result might not count as one that appeared in the session. The check comes first, though:

1. Verify that the URL is one you expect.
2. Send it in a `user.message`.

Do this for the URLs that the agent must fetch, and skip any link that fails the check.